**Is it true that some students used StudyFetch for more than 240 days in a row?**

Yes. Anthropic's case study on StudyFetch reports that some students maintained study streaks of over 240 days on the Claude-powered learning platform. The figure describes some students and is not an average across all users. The case study attributes this engagement to StudyFetch's implementation of spaced repetition and interactive learning. CEO and co-founder Esan Durrani said streaks and time spent are not the end point: "Our goal isn't just engagement, it's actual learning." He added his view that "Students spend hours on our platform because they're truly mastering the material."